Tom manages a two-person outbound team at an industrial cleaning company with a tight prospecting budget. His reps want to collect as many contacts as possible right away, and he wonders whether it would be better to choose the companies first.

Enrichley, a plugin on the Claude marketplace for finding B2B (business-to-business) leads, recommends building a precise company list first. Its stated reason is that enrichment spend, the money paid to add details such as work emails, and outreach then go toward prospects that fit.

In practice, Tom gives Enrichley one customer website, and Company Lookalike finds and scores similar companies. Once that list is precise, he uses People Search to find decision-makers at those companies and Email Finder to find and verify their work emails.